**Code review: a token estimator for a Claude application**

A pull request adds a helper to a Python service that calls `claude-opus-5-6` through the Claude API. The helper sizes prompts with `tiktoken`. The reviewer left these comments.

**Comment 1, blocking.** `tiktoken` is the tokenizer that OpenAI publishes, so it should not be measuring text bound for Claude. Please remove it from this helper.

**Comment 2, on the author's reply that it is "close enough."** It is not close. On typical text, `tiktoken` reports about 15-20% fewer tokens than Claude counts. This service mostly sends source code, and for code the shortfall is much larger. Non-English input has the same problem.

**Comment 3, on swapping in `gpt-tokenizer`.** That change does not fix anything. An estimate from `gpt-tokenizer`, from `tiktoken`, or from any similar library is wrong for Claude.

**Suggested replacement.** The Claude API has a `count_tokens` endpoint that returns accurate counts, and the Anthropic Python SDK exposes it as `client.messages.count_tokens`. The string to measure is sent as a user message:

```python
from anthropic import Anthropic

client = Anthropic()
def count(text: str) -> int:
    return client.messages.count_tokens(
        model="claude-opus-5-6",
        messages=[{"role": "user", "content": text}],
    ).input_tokens
```

To count a whole file, pass `open("CLAUDE.md").read()` as the text.